**Q: Standard vs. Premium seat on Claude Enterprise: what's the difference?**

Usage limits. On a legacy seat-based Claude Enterprise plan, a Standard seat comes with the core Enterprise features and its own usage limits. A Premium seat gives the member everything a Standard seat does, with higher usage limits added.

| Seat type | Includes |
| --- | --- |
| Standard | Core Enterprise features and usage limits |
| Premium | All of Standard, plus higher usage limits |

Both are legacy types that new Enterprise contracts no longer offer. They apply only to organizations that received them before the transition to usage-based billing and that see them listed in **Organization settings > Members**.